Priya is a junior analyst at a small investment firm, and most of her week goes to reading filings, pulling numbers into spreadsheets and writing up what she found. She wants an AI assistant that suits this kind of work. Claude for Financial Services is Anthropic's offering for that need: it gives financial professionals AI assistance with research, analysis and documentation tasks. Priya could use it to complete a research task on a company, to build a financial model from the figures, and then to create the investment documentation that presents her conclusions. Her workload matches the profile that benefits most, because Claude for Financial Services works best for users who must process large volumes of financial information and turn it into analytical outputs.